**Q: I assume all my `stop_reason` comparisons are garbage once I port from Text Completions to Messages in the `anthropic` Python SDK. Rewrite them from scratch?**

No, two of the values survive the port. `stop_reason` tells you why generation ended, and both `"stop_sequence"` and `"max_tokens"` carry over from Text Completions to `client.messages.create()`, so checks on those strings can stay.

What needs adding is `"end_turn"`, the new value that Messages reports for a normal completion. Code written for Text Completions has no branch for it, so look at how your logic recognizes an ordinary finish and make sure it accepts `"end_turn"`. This comes up in the 0.x to 1.x upgrade because 1.x removed `client.completions.create()`.